**Is there a way to get Claude working with my online store and my Amazon account together, rather than one at a time?**

Windsor.ai for E-commerce, a plugin listed in the Claude marketplace, is aimed at that. It lets you report on and update your stores, marketplaces and shopping feeds from Claude, with the work going through Windsor.ai. Six platforms are covered: Shopify, Amazon Seller Central, WooCommerce, BigCommerce, Klaviyo and Google Merchant Center. A seller with a Shopify store and an Amazon Seller Central account, for example, would find both among the platforms that the one plugin handles.